The only security engineer at a regional retailer has been told to estimate the cost of having AI check all of the company's code for flaws. He has no past project to base a number on.

A small trial is what Anthropic suggests in "Preparing your security program for AI-accelerated offense." Its practical tip has four parts:

1. Pick one internet-facing service with few current owners.
2. Scan its input handling and its auth logic, the code that makes authentication and authorization decisions.
3. Run the AI agent in isolation.
4. Add a verification step, so that the team acts on confirmed findings.

Anthropic's reasoning is that one service done properly is a reasonable basis for estimating what a broader program will cost. The engineer can finish that single service first and build his estimate from it.